Retrieving the actual file of a Zoom cloud recording is an authenticated request, since its download URL requires authentication. The approach shown in the Zoom plugin for Claude (anthropics/knowledge-work-plugins), in its REST API recordings reference, is to take the URL from the recording files and pass a token in the `access_token` query parameter:

```bash
GET {download_url}?access_token={token}
```